**`results/sweep.jsonl` in the latency cookbook**

`results/sweep.jsonl` logs the sweep over the `desk_agent` eval in the Claude Cookbooks latency cookbook, one line per attempt that counts. A line gives the setting (`caching` is `"on"` on every line), the task, token and seconds totals, and each model call's seconds, first-token seconds (`call_first_token_secs`, thinking included), and output and thinking tokens. Timings are the service's own timing of each request, less the time it waited on a step only the authors' test harness adds, plus a fixed 0.13 seconds a call to stand for the network. Timings from a reader's own client will differ by their network.